Does a developer have to switch anything on before Claude's safety classifiers can halt a response partway through a stream? No. This behavior is always on, whether the app calls the Messages API or follows the events of a Managed Agents session (in beta for this feature, on the Claude API and Claude Platform on AWS). Text may already be on a user's screen when the stop arrives, and the API can't retract it, so the stream handler must detect the stop and discard that text. The feature's name is streaming refusals.